The current Claude lineup has four models with these base prices per million tokens.

| Model | Input | Output |
| :--- | :--- | :--- |
| Claude Fable 5.2 | $8 | $40 |
| Claude Opus 5.6 | $4 | $20 |
| Claude Sonnet 5.6 | $2 | $10 |
| Claude Haiku 5.5 | From $0.10 | From $0.50 |

Each of the four has a 1M-token context window and a maximum output of 128K tokens on the synchronous Messages API.